Each repository at a robotics lab holds one set of test-procedure instructions for Claude, with the main instruction file at the top level. A new engineer asks whether the upload pipeline must first wrap everything in an extra folder, and whether skipping that would move files around.

These are custom Agent Skills uploaded through the Claude API's Skills API, and the main file is `SKILL.md`. The answer depends on the `skills-2025-10-02` beta header. Requests that send it must place the files inside a top-level directory whose name matches the Skill's `name`.

The Skills API is out of beta and works without that header. In that case `SKILL.md` may sit at the root of the upload, so the repository contents can be sent with no wrapper folder. Stored paths come out the same under either layout. A pipeline that keeps sending the header still needs the matching directory.